**`page.data` from an EFS eligibility list request**

`page.data` holds the list versions returned by the beta eligibility call in the Anthropic Python SDK. A platform offering Enterprise Frontier Safeguards (EFS) on Amazon Bedrock reads the newest list's ID from it:

```python
import anthropic

client = anthropic.Anthropic()

page = client.beta.user_profiles.eligibility_lists.list(
    policy="efs_edc_20261119",
    limit=1,
)

for version in page.data:
    print(version.id, version.file.size_bytes, version.file.sha256)
```

The platform then downloads that list to its own systems and looks for the end customer, using the same check as on Claude Platform. Anthropic's account team has a script for the lookup and should be asked if the customer is absent.